**`CLAUDE_AX_STARTUP_QUIET_MS` in Claude Code**

`CLAUDE_AX_STARTUP_QUIET_MS` is an environment variable that changes how long Claude Code pauses at startup in screen reader mode, its opt-in plain-text interface. The pause falls between the confirmation line, such as `[Screen Reader Mode: on via flag]`, and the first prompt. It lasts 3 seconds unless you change it, which gives the screen reader time to finish speaking the line. Any keypress ends the wait early. The variable requires Claude Code v2.1.217 or later.